# Worked example: asking a PDF question with citations on Amazon Bedrock (Python)

A person who asks Claude about a PDF often has to take it on faith that the document was interpreted correctly. Claude's citations feature answers that problem by showing exactly where in the document each piece of information came from. This example, from the Claude Academy course on Claude with Amazon Bedrock, turns the feature on for `earth.pdf`, a four-page excerpt of the Wikipedia article Earth saved in the same folder as the code.

```python
with open("./earth.pdf", "rb") as f:
    file_bytes = f.read()

messages = []

add_user_message(
    messages,
    [
        {
            "document": {
                "format": "pdf",
                "name": "earth",
                "source": {"bytes": file_bytes},
                "citations": {"enabled": True}
            }
        },
        {"text": "How were Earth's atmosphere and oceans formed?"},
    ]
)

response = chat(messages)
```

The first two lines open the file in binary mode (`"rb"`) and read its bytes. Next, one user message is built from two parts: the document and the text question about it. `add_user_message` and `chat` are functions that the course code calls, the first with the message list and the two parts, the second with the finished list.

One line does the citation work. `"citations": {"enabled": True}` inside the document dictionary tells Claude to keep track of where it finds information and to include that citation data in its reply.

The reply therefore has a different shape from a plain answer. It arrives in several parts: text parts hold the ordinary explanation of how the atmosphere and oceans formed, and citations content parts hold structured data that ties statements in that explanation to locations in the PDF.